**Finding out that MCP webhook delivery was suspended**

After repeated failed deliveries, a server may stop retrying to a webhook endpoint. A client using the MCP Events extension (SEP-3415, Final, created 2026-10-05) can discover this the next time it refreshes the subscription with `events/subscribe`, provided the server includes the optional status object. By the time the client reads the suspension report, that same refresh has already switched delivery back on. The report appears as `active: false` inside `deliveryStatus`, the field stating whether events are currently being delivered.